A furniture retailer's product-description generator reaches Claude through Microsoft Foundry. A new analyst plans to build the quarterly cost review entirely on Anthropic's organization-level spending reports.

That plan rests on an assumption she shouldn't make. The documentation page for the Usage and Cost Analytics API does not list Amazon Bedrock, Vertex AI or Microsoft Foundry traffic, so `GET /v1/organizations/analytics/usage` and `GET /v1/organizations/analytics/cost` may not cover the generator's requests.

Her first step is to ask whether this traffic appears in any organization whose usage reports she has a credential for. If it doesn't, two other records can profile the spend. One is the set of `usage` objects the application has logged from its Claude responses. The other is the billing view of the cloud platform itself, in her case Microsoft Foundry.